A handover note left for the new maintainer of a recycling company's pickup-scheduling server ends with "proxy migration: part two still open." The pods already run, Claude Enterprise reaches the server, and the maintainer has to work out whether part two applies and when.

The server uses an MCP tunnel installed with Helm. Part two is finishing the egress policy, the chart's rules for outbound connections. It applies to a running stack whose forward proxy (the network's HTTP proxy for outbound traffic) was added under `mcpServers` in that policy, so a look at `networkPolicy.egress.mcpServers` in `values.yaml` settles the first question.

This second change removes the pods' direct route to Anthropic. A tunnel client that lacks the forward proxy's address loses its connection when that route closes. The change is therefore made only after the tunnel client's `doctor` check shows that each pod uses the forward proxy.